**What comes after the variant table?**

*My extra page for a Claude API eval hillclimb (beside `report.html`) has its variant summary. A teammate wants to see individual cases next. What shape should that take?*

Build a second table with one row per eval case. Across each row, list the score from every variant (each version of the app that was scored) so they sit side by side, and mark where a score rose or fell. For navigation you have a choice. Either make the table sortable, or group the rows by `tags[0]`, the first tag on each case. If you group, give each group a mean. A case tagged `["billing", "long"]` lands in the `billing` group.